A department head needs the budget PDF that someone uploaded to Slack earlier in the year. Ordinary searches return chat messages about the budget, and he wants the document itself.

The slack-search skill in the partner-built Slack plugin (GitHub repository anthropics/knowledge-work-plugins) searches for files with the `content_types="files"` parameter, combined with a type filter. The type filters are `type:images`, `type:documents`, `type:pdfs`, `type:spreadsheets` and `type:canvases`, the last being for Slack Canvases. The skill's own example matches his case closely:

```
content_types="files" type:pdfs budget after:2025-01-01
```

This looks among files, keeps only PDFs, matches the keyword `budget`, and limits results to those after 2025-01-01. Swapping in `type:spreadsheets` would look for a spreadsheet version of the budget.